**Q: I'm defining a type for what comes back when I list plugin marketplaces. Which fields does each item carry?**

Every object in the `data` array of List Plugin Marketplaces (`GET /v1/organizations/plugin_marketplaces`, a beta Claude Plugins API endpoint limited to Claude Enterprise organizations without HIPAA readiness enabled) has ten fields. The `type` field is always `"plugin_marketplace"`. Here is an illustrative item:

```json
{
  "id": "marketplace_01HxQ3v9KpZ2mTn8RwLc4Ys7",
  "created_at": "2026-03-14T09:26:53.589793Z",
  "default_installation_preference": "auto_install",
  "last_sync_ended_at": "2026-03-14T09:26:53.589793Z",
  "last_sync_read_sha": "9fceb02d0ae598e95dc970b74767f19372d61af8",
  "name": "engineering-tools",
  "owner": {
    "type": "organization"
  },
  "source": "github",
  "sync_status": "success",
  "type": "plugin_marketplace"
}
```

Make four of them nullable: `default_installation_preference`, `last_sync_ended_at`, `last_sync_read_sha` and `sync_status`. For `source`, `sync_status` and `default_installation_preference`, a value the API doesn't yet name is returned as stored, so accept unknown strings.